On a wide monitor, a history teacher's online essays stretch from one edge of the screen to the other. She has set them in a serif face and wants to know how wide the text column should be and how far apart the lines should sit.

The frontend-design skill, part of the Frontend Design plugin in anthropics/claude-plugins-official, gives Claude a default: line lengths of less than 80 characters. It makes two adjustments for serif type. Serif typefaces can have slightly longer line lengths, and serif body text should get slightly more line-height, the vertical spacing from one line to the next, than a sans-serif would.

For her essays, that means starting from a column under 80 characters, allowing it to run slightly longer because the face is serif, and spacing the lines a little more openly than she would for sans-serif text.